Lucia runs a landscaping crew and has a list of prospects ready to email. Some addresses are confirmed and a few are only inferred. She doesn't want to hold up the whole list, and she doesn't know whether the unconfirmed ones matter.

The outreach-composer skill in Anthropic's Small Business plugin tells Claude: "Always separate verified from inferred in the approval." In the skill's sample batch, where 3 of 12 contacts are inferred, Claude names those three companies and asks:

```
Approve all 12, approve the 9 verified only, or make changes?
```

The skill gives two reasons. Separating the groups gives the owner a real choice instead of an all-or-nothing one. Also, the owner can't be expected to know about the domain-reputation risk, meaning the harm that bounced mail at volume does to the domain she sends from. Lucia can approve her verified contacts alone.